**A preselected client option on a tunneled connector's form**

Seeing **Your own OAuth client** become selected on a Claude Enterprise connector form is expected after an Owner switches on one particular setting for an MCP server behind an MCP tunnel. That setting is **Tunnel OAuth configuration**, which keeps the sign-in URLs in the connector. The selected option refers to a client you registered with the OAuth authorization server yourself. Dynamic client registration is the other approach to use with this setting.